**Claude Desktop: protocol and port**

Claude Desktop sends its network traffic as HTTPS on port 443. Voice call audio is excluded from that statement. The other exception comes from configuration: if an organization sets a custom port for OTLP, for an LLM gateway, or for an MCP (Model Context Protocol) server, traffic to that destination uses the configured port instead of 443.